**Where the browser-use-demo's accessibility tree comes from**

To describe a web page's structure, Anthropic's browser-use-demo quickstart extracts an accessibility tree, keeps track of references to elements, filters by visibility and formats the result as YAML. That logic was not written from nothing: it was adapted from Microsoft Playwright's own tree generation in `packages/injected/src/ariaSnapshot.ts` so that it would work with the browser tools API. The demo's changelog in anthropics/claude-quickstarts dates the adaptation to 9/23/25, and the resulting file is `browser_use_demo/browser_tool_utils/browser_dom_script.js`.